An hour after updating a redirect URI, the operator of a restaurant menu-translation tool sees a list of pre-launch testers reappear in the Claude Console. Her largest account linked with no spending limit, and she worries it has been cut down to $50.

The tool is a live Linked billing app, the beta Claude Platform OAuth feature that bills Claude API requests to a customer's linked organization, and her edit went to Anthropic's review. Until approval, **Who can link** reverts to **Test users only**, and the **Test users** list returns with the same people as before. She can add and remove names, which is how someone who must connect now can do so.

Her large account is unaffected: an already linked organization keeps its cap setting, whether above $50 USD or absent. A change to a cap during this period follows the testing rules. With invoiced billing, changes aren't reviewed.